A clinical pharmacologist is asked why her team picked this amount of a drug, given this way and this often. The clinical-trial-protocol skill in Anthropic's anthropics/healthcare repository has Claude set out that reasoning in subsection 4.3, Justification for Dose, about 30 lines.

For drugs, Claude explains how the dose was selected: from the Phase 1 maximum tolerated dose (MTD) or recommended Phase 2 dose (RP2D), Phase 2 dose-finding, or pharmacokinetic/pharmacodynamic (PK/PD) modeling. It adds the rationale from preclinical data (animal studies, human equivalent dose or HED calculation) and from prior clinical data (safety, efficacy signals), gives the route and frequency rationale, and cites specific studies or data.

For devices, the same subsection covers device specifications and settings if applicable, procedure specifications such as surgical technique or implantation approach, and the rationale for procedure timing or frequency.